**Q: I assumed a concept map from the Playground plugin would be the two-panel arrangement, sliders on one side and a preview on the other. Is that how it works?**

No. The concept-map template of the playground skill, part of the Playground plugin in anthropics/claude-plugins-official, says that canvas-based playgrounds differ from the two-panel split. Its wording is: "The interactive visual IS the control". Users drag nodes and draw connections directly on the canvas rather than adjusting sliders, so the picture that they look at is also the thing that they operate. A sidebar still exists, but its role is only to supplement the canvas, which it does with toggles and list controls. The main input to a concept-map playground comes from handling the nodes and connections themselves.